**Q: Do I have to stand up a whole tracing backend just to check what the Anthropic Python SDK emits? I only want to eyeball the spans on my laptop.**

No, printing them to the console is enough for that. OpenTelemetry's `ConsoleSpanExporter` writes each span (the record of one traced operation) to the console. Wrap it in a `SimpleSpanProcessor`, add that to a `TracerProvider`, and register the provider. The three imports come from three different modules, so copy them as written:

```python
from opentelemetry import trace
from opentelemetry.sdk.trace import TracerProvider
from opentelemetry.sdk.trace.export import ConsoleSpanExporter, SimpleSpanProcessor

provider = TracerProvider()
provider.add_span_processor(SimpleSpanProcessor(ConsoleSpanExporter()))
trace.set_tracer_provider(provider)
```

Run these lines ahead of the first Claude API call that should be traced.